While moving a library's book-recommendation chatbot behind a password-protected proxy, a Java developer hits two questions. Her requests use HTTPS, so a proxy type named HTTP looks wrong, and the `Proxy` object she built holds only a hostname and port.

The Anthropic Java SDK answers both on the client builder. `Proxy.Type.HTTP` also carries HTTPS requests, so it is a valid choice for her Claude API traffic:

```java
import com.anthropic.client.AnthropicClient;
import com.anthropic.client.okhttp.AnthropicOkHttpClient;
import java.net.InetSocketAddress;
import java.net.Proxy;

AnthropicClient client = AnthropicOkHttpClient.builder()
    .fromEnv()
    .proxy(new Proxy(Proxy.Type.HTTP, new InetSocketAddress("proxy.example.com", 8080)))
    .build();
```

The password is handled by a second builder method. When a proxy needs a password, call `proxyAuthenticator()` on the same `AnthropicOkHttpClient.builder()` chain in addition to `proxy()`. Her library's setup requires both calls.